**Why one credential change records two events**

Adding a Claude Tag Bundle credential, deleting it, or changing its hosts puts both a credential event and a rule event in the Activity Feed. The hosts and paths that receive a credential count as a proxy rule, as does a domain entry. Adding either a credential or a domain entry records `ccr_agent_proxy_rule_created`, and deleting either records `ccr_agent_proxy_rule_deleted`. Editing a domain entry, or a credential's hosts or paths, records `ccr_agent_proxy_rule_updated`. These changes can come from claude.ai or the Claude Tag API (beta, Claude Enterprise only).